**The condition `quiet_steps >= QUIET_LIMIT and reminders < MAX_REMINDERS`**

This condition gates the reminder in Anthropic's Python loop for a quiet Claude agent (betas `thinking-display-updates-2026-08-18` and `mid-conversation-system-clear-at-2026-08-21`), where `QUIET_LIMIT = 5` and `MAX_REMINDERS = 3`. It is tested last in each pass. Before it, the loop appends `response.content` as the assistant message, breaks unless `stop_reason` is `"tool_use"`, and appends the `tool_result` blocks as a user message. When the condition holds, a turn-scoped system message (one lasting until the next user message) follows the tool results, `quiet_steps` goes to 0 and `reminders` rises by one.

```python
if quiet_steps >= QUIET_LIMIT and reminders < MAX_REMINDERS:
    messages.append(
        {
            "role": "system",
            "content": REMINDER,
            "clear_at": "next_user_message",
        }
    )
    quiet_steps = 0
    reminders += 1
```